**Getting a better-crafted spreadsheet than the default**

A user who wants a file from Claude to exceed its default level of execution can state the design standard in the request. For a vendor comparison spreadsheet headed to a CFO, that might mean adding phrases like "surgical precision and craft" or "expert-grade execution" after listing what to compare. The technique is to use specific design language, and such cues steer Claude toward stronger results.